The "Smart reports" setting, found in Organization settings > Capabilities > Analytics, must be turned on before an organization can delegate smart reports access. Smart reports show how the organization uses Claude, and delegation lets team leads or department heads run them without being admins. The organization also has to be on a Claude Enterprise plan.